**Check Performance in Excel only touches truly unused cells, so I can run it on my original file before using Claude for M365, right?**

Not safely. Save a copy of the workbook first. The tool, found under Review, Check Performance, removes formatting from empty cells, which is a useful way to lighten a workbook so that Excel handles the steps from Claude for M365 faster. The catch is that it strips formatting from cells that look empty. A cell used for pixel art, where colored cells form a picture, holds formatting but looks empty to the tool, so it loses that formatting too. With a saved copy, you still have the original if Check Performance clears something you wanted to keep.